`diligence-grid` is a cookbook in Anthropic's GitHub repository anthropics/claude-for-legal, stored under `managed-agent-cookbooks/diligence-grid`. It is a Claude Managed Agent template that performs batch document review over a virtual data room (VDR). The template shares its source with the repository's `corporate-legal` plugin, and its directory serves as the Managed Agent cookbook for `POST /v1/agents`. Like the other legal cookbooks in the repository, it is described as a starting point that a team adapts to its own systems, not as a finished product.